**New to this. My MCP server uses HTTPS. Is changing the route to `https://` enough for the MCP tunnel's proxy, or is there certificate setup too?**

There's one more step. In the Claude Enterprise MCP tunnel stack, `mcp-proxy` needs to know which certificate authorities (CAs) verify an `https://` route, and you have two ways to tell it.

The first is `upstream.tls.include_system_cas: true`. The proxy then trusts public CAs plus any CA that you added to the image. This setting is `false` by default, so you must turn it on:

```yaml
upstream:
  tls:
    include_system_cas: true
```

The second is `upstream.tls.ca_file`, which has no default. Set it to the path of a CA bundle, and mount that bundle in the proxy's container.